**What are some of the tool names in the Padlet connector for Claude? I want to see how it's broken up.**

The Padlet connector for Claude exposes separately named tools. Those with create or add in the name include `create_padlet`, `create_posts`, `create_post_connection`, `create_padlet_arcade_activity`, and `add_comment_to_post`. There is also `get_current_user_info`. On the removal side, the list has `delete_comment`, `delete_automations`, and `delete_custom_fields`. Deleting comments, automations, or custom fields is irreversible in this connector, and such operations are annotated as destructive so the assistant confirms with the user first. This is a selection from the listed tools.